Tool use, the Claude feature in which a developer gives Claude tools to call, reached the Console Workbench on November 20, 2024. Anthropic added the support to the Workbench at console.anthropic.com/workbench. From that release, Claude Platform users could work with tool use in this part of the Console.